**Reading `not_captured` versus `stored_copy_unavailable`**

`not_captured` says that no copy of the flagged message was stored. `stored_copy_unavailable` says something different: Anthropic can't return the stored copy. The Safety Cases API puts one of these values in `details.content_unavailable_reason.type` when a message read (a request to read a flagged message) returns no content, that is, when `details.content` is `null`. With either value, investigate the message using your own logs.